An equity analyst building a valuation workbook exports figures from his financial data provider, saves them, and pastes them into a spare tab so that Claude for Excel can read them. He repeats the routine each quarter and wonders whether his provider can be linked instead.

Connectors give Claude context from external tools beyond the open file. Common connectors used with Claude for M365 include S&P Global, LSEG, and Daloopa for financial data, along with any custom connectors that the organization has enabled.

To check what he can use, the analyst clicks the **+** button below the chat input and selects **Connectors**. This describes signing in directly with a Claude account; on a third-party platform, connectors are the MCP servers an admin configures. Custom connectors can introduce security risks and call for review before being enabled.